**`CLAUDE_CODE_DISABLE_1M_CONTEXT`**

Setting `CLAUDE_CODE_DISABLE_1M_CONTEXT=1` keeps Claude Code at a 200K token context window on Google Cloud's Agent Platform (formerly Vertex AI).

```bash
export CLAUDE_CODE_DISABLE_1M_CONTEXT=1
```

It matters for the models that otherwise get the 1M token window by default there, with no `[1m]` suffix on the model ID:

- Fable models
- Sonnet 5 and later
- Haiku 5.5
- Opus 4.7 and later